**Q: My shop is fairly new and I've done maybe two jobs like the one I'm quoting. Am I right that this is enough history for the proposal-builder skill to work with?**

A: Yes, provided they match. The pricing method of the proposal-builder skill, part of Anthropic's small-business plugin, builds prices from comparables, which are past jobs similar to the new one, and it says two or three are plenty. Even one is described as thin but usable if it is close.

What makes a comparable good is a match on three things: the type of work, the rough scale and the customer type. If your two jobs line up with the new one on those points, they meet the method's standard.